**Asking Claude for a one-time plug**

To have Claude plug a single reconciliation gap, a request names the wallet and its short address, the asset symbol, the platform, the direction (INFLOW or OUTFLOW), and the amount with its fiat value. All of these fit in one line:

```
Please plug the reconciliation gap for wallet "<name>" (<short-address>), asset <symbol> on <platform>. Direction: <INFLOW/OUTFLOW>, amount: <amount> (<$fiat>).
```

Once pasted into the chat, it needs no further context. This is the Plug prompt format of the dashboard built by tres-recon-gaps, a skill in the TRES Finance plugin for Claude Code.